**I'm writing an onboarding script that invites new hires to our Claude Console organization. I can just authenticate with an API key, right?**

Not by default anymore. As of January 7, 2027, the default in a Claude Console organization is that API keys can't perform sensitive actions, and inviting members is one of those actions. The credential to use for that kind of work is an access token, so build your onboarding script around an access token instead of an API key. If you're copying the approach from an older example that sends invitations with an API key, that example reflects the behavior before this default changed.